**Re-run** on the **Claude Code Review** check run gets you a new review even when Code Review, Claude's managed service for GitHub pull requests, kept an earlier result after your push. Commenting `@claude review` as a top-level pull request comment achieves the same thing. Either action works when you want a new review anyway.